Picture a customer who opens the Linked billing approval page (beta, Claude API), changes their mind and presses **Cancel**. Nothing gets linked, and once the browser is back at the developer's app, the app is handed an error. A colleague who has no linkable organization, and so is offered nothing to approve, produces the same error by returning to the app. In both situations the code is `access_denied`, which other causes can also produce. Linked billing is the feature that bills an app's usage to the customer's Claude organization.